A research associate at a small brokerage follows a handful of retailers that her firm has written about for years. One of them has just reported its quarter, and her senior analyst wants a write-up that would look at home beside notes from the large banks.

Anthropic's GitHub repository anthropics/financial-services has a skill for this job. The earnings-analysis skill, part of the earnings-reviewer agent plugin, creates professional equity research earnings update reports. These analyze quarterly results for companies already under coverage, meaning the firm already publishes research on them. The skill follows institutional standards, which it names as the JPMorgan, Goldman Sachs and Morgan Stanley format. She can invoke it with a request such as "Analyze [Company]'s quarterly results". The repository states that its agents draft analyst work product for review by a qualified professional, so her senior analyst still signs off.